`onVideoCanvasSubscribeFail` is a Zoom Video SDK callback that fires with a reason code when a video canvas subscription fails. The Zoom plugin's "Common Issues" guide for Windows lists seven reasons. Code 0 is None. Code 1, HasSubscribe1080POr720P, means an HD subscription already exists. Code 2, HasSubscribeTwo720P, reflects the maximum of two 720p subscriptions. Code 3, HasSubscribeExceededLimit, means too many subscriptions. Code 4, HasSubscribeTwoShare, reflects the maximum of two share subscriptions. Code 5, HasSubscribeVideo1080POr720PAndOneShare, is a combined limit, and code 6 is TooFrequentCall.